A climbing gym chain employs hundreds of route setters and front-desk staff, but its class-booking assistant is run by a few engineers. The administrator who is unblocking Claude's web console asks whether the approval must apply to the whole company.

It can be narrower. When the Claude Console app of Claude Models on Google Cloud (Anthropic managed) is allowed in the Google Admin console, the **Scope** step offers two choices. To cover the people who hold `roles/claude.admin`, the one predefined IAM role that opens the Claude Console, click **Select org units**, click **Include organizations**, select the checkbox of each organizational unit those people are in, and click **Select**. To cover everyone, leave the top organizational unit selected. Clicking **Continue** leads on to **Access to Google data**. The administrator needs the **Service Settings** privilege for these steps.